**Q: I figured the canva-creator skill would have Claude generate Canva designs one by one and show each as it finishes. Isn't that how it works?**

It's the opposite. The canva-creator skill in Anthropic's small-business plugin tells Claude to fire all the Canva generation requests within a batch at once and to present the selection after all jobs complete. Its reasoning is about waiting time: generating designs one at a time makes the owner sit through N round trips instead of one. The skill's example of the wrong approach has the owner watching eight designs trickle in over 10 minutes. In the recommended flow, Claude polls all the batch's jobs concurrently, exports each design once they finish, verifies them visually and then presents them.